`ModelUsage` is a TypedDict introduced in version 0.2.126 of the Claude Agent SDK for Python as the value type of `ResultMessage.model_usage`. That field changed from `dict[str, Any]` to `dict[str, ModelUsage]`, and the new type mirrored the shape used in the TypeScript SDK. It included two optional fields, `canonicalModel` and `provider`, for stable model identification across provider-specific aliases.

```python
def show(result: ResultMessage) -> None:
    for key, usage in result.model_usage.items():
        print(key, usage.get("canonicalModel"), usage.get("provider"))
```